**Q: I heard Lyft's human agents stopped multitasking across chats once Claude came in. Is that accurate?**

It is. Anthropic's case study on Lyft reports that, after the company adopted Claude for its AI support assistant, agents handle one customer at a time instead of juggling multiple chats. That gives them room to understand the full context of an issue, think critically about solutions and anticipate what else a customer might need. The case study also says Lyft's support agents now report seeing a real career path at the company, which it presents as a meaningful shift away from the burnout that often characterizes support teams.